**MCP tunnels and the two Anthropic-operated cloud platforms**

MCP tunnels let Claude Managed Agents (beta) reach a private MCP server. They are in research preview, need an access request, and are available only on the Claude API. On Claude Platform on AWS and on Claude Models on Google Cloud (Anthropic managed), you can't use them. The choice of environment makes no difference there: a cloud environment and a self-hosted sandbox both lack MCP tunnels on those platforms.